**Cloudflare can't read the payloads, so tunnels count as ZDR, right?**

*That was my reading of how MCP tunnels on Claude Platform work.*

No. MCP tunnels, a research preview that connects a workspace to private Model Context Protocol (MCP) servers, are not eligible for zero data retention (ZDR). You are right that Cloudflare, which provides the outbound transport, cannot read MCP request or response payloads, but that doesn't change the ZDR status.

For the data-flow boundary and subprocessor details, read the Security model part of the MCP tunnels on Claude Platform page. Cloudflare acts as a subprocessor for this research preview. It receives connection metadata: the egress IP address of the host running its `cloudflared` connector, a host fingerprint, connection timing and byte-volume, and your assigned `*.tunnel.anthropic.com` subdomain. Anthropic's agreement with Cloudflare restricts its use of that telemetry.